attribution-reconciliation is a skill in OpenAI Ads Optimizer by Automations.app, a Claude plugin of educational skills for OpenAI ChatGPT Ads. It explains why the totals shown in Ads Manager, in analytics and in a CRM differ from one another. To do so it relies on matched definitions and takes uncertainty into account.